**What to strip before sending a Claude Tag domain entry back**

Fetching an allow or block entry from a Claude Tag Bundle gives you more than an update should contain. Discard the IDs, the type, the timestamps, and the read-only flag, leaving `match` and `action`. Then look inside `match` for the extra Common Expression Language (CEL) condition field and drop it, because the Claude Tag API (beta, Claude Enterprise organizations only) has no way to set it. That field is `match.condition`, spelled `request_match.condition` in Rust and `Match.Condition` in C# and Go.